After an afternoon of delegated work, Renée found that some helper folders had vanished immediately while others were still on disk. She maintains a game engine and had asked Claude Code to give each subagent (a helper spawned inside the session) its own git worktree, a separate working directory with its own branch.

The difference comes from a git check that Claude Code runs when the subagent finishes. If the worktree contains changed files, untracked files or new commits, it stays until it qualifies for Claude Code's periodic sweep of old worktrees. If `git status` is clean and there are no new commits, Claude Code can remove it right away.

One exception applies: when a `WorktreeCreate` hook created the subagent's worktree, this git check is not the path taken, and removal follows WorktreeRemove instead.